**I expected sarek to drop the VCFs and BAMs into one folder, and atacseq to do the same with peaks and tracks. Is that so?**

No, each file type has its own location. According to the nextflow-development skill in Anthropic's bio-research plugin, the nf-core sarek pipeline puts VCF files in `results/variant_calling/*/` and BAM files in `results/preprocessing/recalibrated/`. The nf-core atacseq pipeline also splits its key outputs: peak calls go in `results/macs2/narrowPeak/`, and coverage tracks go in `results/bwa/mergedLibrary/bigwig/`. All four paths sit under `results`, the output directory that the skill's run command sets with `--outdir results`.